**`repositories` versus `read_only_repositories`**

`repositories` and `read_only_repositories` are the two arrays in the response of Get Bundle Repositories, the beta Claude API endpoint that reports a Claude Tag Bundle's GitHub access. The `repositories` array lists the GitHub repositories to which the Bundle grants Claude write access. The `read_only_repositories` array lists those with read-only access. A repository with write access is only in `repositories`, so it is not repeated in the read-only array.